`aws_region` sets the AWS region on the beta SDK client for Claude Platform on AWS. That is the Python name; TypeScript and PHP call it `awsRegion`, Go `AWSRegion`, Java and Rust `.region()`, and C# `AwsClientOptions.AwsRegion`. When it is unset, the client reads `AWS_REGION` from the environment. Every SDK except Java then tries `AWS_DEFAULT_REGION`, and the TypeScript and Rust SDKs go on to check your AWS config file. Java reads the environment only through `AwsBackend.fromEnv()`.